**Our integration now has to reach two Claude workspaces, and its legacy workspace key only covers one. How should the replacement key be scoped?**

Scope it to the organization. The normal choice for a personal or service account key that succeeds a workspace key is the old key's workspace, and needing more than one workspace is the exception to that rule.

Organization scope adds a requirement: each Claude API request must name its workspace in the `anthropic-workspace-id` header. Without the header, the API returns a 400 `invalid_request_error`. In the Python SDK:

```python
client = Anthropic()  # reads ANTHROPIC_API_KEY

message = client.messages.create(
    model="claude-opus-5-6",
    max_tokens=1024,
    messages=[{"role": "user", "content": "Hello, Claude"}],
    extra_headers={"anthropic-workspace-id": "wrkspc_01AbCdEfGhJkLmNpQrStUvWx"},
)
```

Workspace IDs appear in the **ID** column of the Workspaces page in the Claude Console.